**Async tools in the Claude API**

Async tools are a Claude API feature for custom tools that take minutes to finish. When Claude calls such a tool, your application answers immediately with a running result, a `tool_result` block whose `status` is `"running"`. It sends the tool's real output later, once the work is done. The agent therefore doesn't go silent for the length of the job. You need a model that supports async tools and a tool loop of your own. If you send requests through an SDK or the CLI, use the latest version.